Claygent is the AI research agent inside Clay, a sales outreach platform for RevOps and growth teams, and it helps users build and enrich lead lists. Anthropic's Clay case study describes two other features beside it. A data organization feature transforms broad CRM segments into specific, targeted lists, and a personalized messaging feature creates tailored content for cold calls and email campaigns.